Wanting Claude to reach both a test server and her team's wiki, a technical writer adds a second destination to a config file, starting each entry with a dash. The proxy container now exits with `cannot unmarshal !!seq into map[string]string`.

The container is mcp-proxy, Anthropic's proxy in the MCP tunnel built by the `/create-docker-mcp-tunnel` command (mcp-tunnels plugin). The error means that `routes` in `config/mcp-proxy.yaml` was written as a YAML list. The setting must be a flat map from subdomain to upstream URL, in the form `routes: { name: http://host:port }`, and not a list of objects. Several routes are allowed:

```yaml
routes:
  echo: http://hello-mcp:9000
  wiki: http://wiki-mcp.internal:8080
```

Each upstream value needs a port and must not contain a path. Config changes always need `docker compose restart mcp-proxy`.